Kenji leads a faculty reading group that meets three times this term. He wants to spread one piece of AI training for teachers across those meetings and needs to know how the material divides.

Teaching AI Fluency on Claude Academy comes in three parts, one for each meeting:

1. "Introduction and approaches to teaching AI Fluency" has 3 lessons on scaffolding student AI Fluency through the 4D Framework.
2. "Assessing AI Fluency" has 2 lessons on designing assessments and assignments that develop and measure student AI Fluency alongside disciplinary expertise.
3. "AI's Impact on disciplinary content" has 2 lessons on building institutional capacity for responsible and meaningful AI integration in pedagogy, assessment, and curricula across disciplines.

Kenji can assign the first three lessons before the opening meeting and two lessons before each of the others.